Designing a receiver for events from an MCP server, Yuki goes looking for the field where she can give the server a bearer token to present on each call. She finds none.

HMAC signing is the only authentication mechanism that the MCP Events extension (SEP-3415, created 2026-10-05, status Final) defines between the MCP server and the webhook callback endpoint. The client supplies a secret in `delivery.secret`, the server signs each delivery with it, and the receiver verifies the `webhook-signature` header. Stripe, GitHub, Slack and Twilio also authenticate deliveries with HMAC alone, and the approach keeps the server's credential surface to a single secret per subscription.

If Yuki's endpoint sits behind infrastructure that demands `Authorization: Bearer` before routing, she points the callback at a forward proxy under her control. It terminates HMAC and re-authenticates to her downstream services.